An embedded-systems programmer had edited text in Vim for fifteen years, and his fingers expected its keys everywhere. When writing long prompts for Claude Code, he drafted them in his editor and pasted them into the terminal, just to keep the keystrokes he knew.

Claude Code 0.2.34, released on April 2, 2025, added Vim bindings for text input, meaning Vim-style keys for editing what is typed into the prompt. The bindings had to be enabled, and that release gave two ways to do it. He could type the dedicated slash command:

```
/vim
```

The other way was to type `/config` and enable them there. With the bindings on, he could write and edit prompts inside Claude Code itself. A later release, 0.2.105 on May 8, 2025, added word movement keybindings for Vim.